**Glossary: agent identity terms in self-hosted Claude Managed Agents**

**Agent identity.** A feature that lets an MCP server or gateway grant separate access to each agent. Your server signs a short-lived token carrying the agent's name.

**Agent token.** The JSON Web Token (JWT) that the server signs. It travels with the named agent's MCP calls.

**Receiver.** The MCP server or gateway that gets the token and verifies it against your published public keys. Configure it to accept an agent's tokens first and have the agent start sending them second, because the agent's calls can fail in the opposite order.

**Issuer URL.** The address where your public keys are published and where receivers fetch them, for example `https://agents.example.com`. It uses `https://`, has neither a path nor a trailing slash, and sits on a hostname that you can keep. A static web host is enough. The Managed Agents server's own address is unsuitable, since the server doesn't serve keys at the paths that receivers fetch.

**Signing key.** The private key that signs agent tokens. The `key_file` setting points to it as a file.

**`key_secret` and `kms_key`.** Two settings that keep the private key out of files. `key_secret` relies on your secret manager, and `kms_key` relies on AWS KMS or Google Cloud KMS.

**Secret manager.** The place where the server keeps vault credentials. The choices are Azure Key Vault, HashiCorp Vault, Google Cloud Secret Manager, and AWS Secrets Manager.

**Environment variable credentials.** A way for an agent's commands to call a service while the sandbox sees nothing but a placeholder.

**Egress gateway.** The component that inserts the real value of an environment variable credential into the agent's requests.